A backend developer named Tomás routes Claude Code to the Anthropic API through `ANTHROPIC_BASE_URL`. He set `CLAUDE_CODE_DISABLE_EXPERIMENTAL_BETAS=1` and assumes the server will never review the commands Claude wants to run in auto mode, the permission mode where a classifier checks actions before they run.

That assumption has an end date. Before February 16, 2027, setting that variable while leaving `CLAUDE_CODE_AUTO_MODE_SERVER` unset turns the server's checks off, with some exceptions. From February 16, 2027, on the Anthropic API, auto mode's server-side checks stay on even with `CLAUDE_CODE_DISABLE_EXPERIMENTAL_BETAS=1` set. This applies whether Claude Code reaches the API directly or through `ANTHROPIC_BASE_URL`, so it covers Tomás's setup.